To control where a math-proof run keeps its files, a user places a `DIR=` token at the very start of the arguments, ahead of the problem text or problem file path, putting quotes around a path that has spaces. Leaving it out sends the run to `./math-proof-solo` beneath the current directory. These rules apply to `/math-proof:solo`, the single-session skill in Anthropic's math-proof plugin for Claude Code, whose argument hint reads:

```
argument-hint: "[DIR=run-directory] <problem statement | problem-file>"
```